**Filling a model dropdown for Claude Platform on AWS**

*Our internal tool lets people pick a model, and it should show only those that decide for themselves when to reason. What goes in the list?*

That behavior is called adaptive thinking, and Claude Platform on AWS supports it on these models:

- Claude Fable 5.2, 5.1 and 5
- Claude Opus 5.6, 5.5, 5, 4.8, 4.7 and 4.6
- Claude Sonnet 5.6, 5.5, 5 and 4.6
- Claude Haiku 5.5

Leave the Mythos family out, since no Claude Mythos model is listed for adaptive thinking on this platform. One dropdown can serve both kinds of call, because the Messages API and Managed Agents have identical model lists on Claude Platform on AWS.